**Which endpoint in the Claude Compliance API gives me a list of groups?**

Use List Compliance Groups, which is a `GET` request to `/v1/compliance/groups`:

```
GET /v1/compliance/groups
```

The path has no group identifier in it, because this is the collection-level call for groups in the Claude Compliance API. The two other group endpoints build on the same base path. Adding a `group_id` gives Get Compliance Group at `/v1/compliance/groups/{group_id}`, and adding `/members` after that gives List Compliance Group Members. All three use the `GET` method.